The storage rule in the Claude for Manufacturing config profile allows commercial rates in an `MFG_*` variable or in the `## Plant rates` file and its private page. It forbids them in a file in a repo, in a file copied between customers, and in the setup file a teammate may be shown. The setup file repeats the `### Commercial rates` lines without their values, leaving only each rate's state:

```markdown
- **Labor rate:** confirmed - on the rates page - given by Pat Doyle, 2026-10-02
- **Burden rate:** set in environment (MFG_BURDEN_RATE)
```